So that users know what to expect from brand discovery, Claude is instructed to walk them through the process before starting and to hold off until they confirm. The walkthrough names Search, Analyze, Generate guidelines and Save as its four stages, and says the search typically runs a few minutes, varying with the number of connected platforms. Questions about the process get answered first. This orientation is step 0 of the discover-brand skill in Tribe AI's Brand Voice plugin.